The `/build-zoom-meeting-app` skill in the partner-built Zoom plugin for Claude limits when the Zoom REST API enters a meeting integration. Step 4 of its workflow reads: "Add REST API only for meeting creation, resource management, or reporting." Claude reaches this step after confirming whether the user wants a Zoom meeting or a custom video session, routing actual Zoom meetings to the Meeting SDK, and pulling in the relevant platform references.